nCino Mortgage LO MCP, a plugin that loan officers use to manage their nCino mortgage pipeline from Claude, flags destructive actions. According to its Claude marketplace listing, the flag is there so that Claude prompts for confirmation before such an action runs. The listing gives the purpose of this step as keeping the user's compliance controls intact.